# Change ticket template: retiring an MCP tunnel connect token across several clusters

**Product:** MCP tunnels in Claude Enterprise. The connect token is the credential that the tunnel client in a tunnel stack reads at startup. This ticket covers cleanup after a planned replacement. A leaked token calls for the leaked-credential response instead.

**Entry condition.** No install of the tunnel stack uses the old token any longer. An install disconnects when its token is revoked, so one unswitched install blocks the whole ticket. For a Helm install where you created the Secret yourself, this command prints the connect token Secret that each pod reads:

```bash
kubectl -n mcp-tunnel get pods -l app.kubernetes.io/instance=mcp-tunnel,app.kubernetes.io/component=gateway \
  -o jsonpath='{..env[?(@.name=="TUNNEL_TOKEN")].valueFrom.secretKeyRef.name}'
```

The output must hold the new Secret name and no other. If the install has a different install name, put it in place of `mcp-tunnel`.

**Task 1: revoke the token. Assignee: an Owner or Primary Owner.**

1. Go to **Organization settings > Tunnels** in claude.ai and open the tunnel's page.
2. Find the old token by its partial **Token** value.
3. Open that token's three-dot menu and select **Revoke**.

**Task 2: delete old Secrets. Assignee: the cluster operator. Blocked by Task 1.**

Add one row for every cluster where a new Secret was created for the new token:

| Cluster | Old name recorded from `tunnel.connectTokenSecret` | Deleted? |
|---|---|---|
| | | |

Delete exactly the Secret named in the middle column, which is the value you wrote down before setting the new name. A cluster where a secrets tool wrote the new token into the existing Secret gets no row, because that procedure keeps the Secret.

**Sequence to preserve:** all installs switched, then the Owner's revocation, then Secret deletion.